**Shouldn't the Claude API just fall back to plain search if my model can't do the code-based filtering?**

*I assumed `web_search_20260318` degrades gracefully on any model.*

It doesn't fall back. From `web_search_20260209` onward, the web search tool defaults to being called from code execution, which is how dynamic filtering (Claude trimming results with code) works. A model without support for programmatic tool calling needs the direct setting spelled out. Leave it off, and the API rejects the request with a 400 error whose message tells you to set it. The fix goes on the tool definition:

```python
tools=[{
    "type": "web_search_20260318",
    "name": "web_search",
    "allowed_callers": ["direct"],
}]
```

With `["direct"]`, Claude calls web search directly and the results are not filtered.